Project ownership in Claude Security, the vulnerability scanner in beta on Enterprise plans, normally passes on when the owner is removed from the organization. The project goes to someone holding the Full role on it. If nobody has Full, it goes to the organization's Primary Owner or an Owner, even if the project was private. The new owner can see the findings, including those for repositories they can't access on GitHub. Paused projects are an exception: they keep the old owner until scanning resumes or someone with "Manage all projects" transfers them.